Claude Certified Associate: Foundations is a credential in Anthropic's Claude Certification Program that validates practical, everyday use of Claude. It is meant for anyone working on Claude-related projects, and it applies to a wide range of roles: consultants, project leads, and people with either business or technical expertise. Anthropic announced it as one of three new certifications on July 23, 2026.